**Stream handlers and first-block assumptions on Claude Opus 5.6**

A streaming client that treats whatever block arrives first as the answer text fails on Claude Opus 5.6, where a response can open with `thinking` blocks. Non-streaming Messages API code with the same assumption fails too:

```python
content[0].text  # breaks when a thinking block comes first
```

Either kind of code is repaired the same way. Inspect the `type` of every content block and read text only from blocks whose `type` is `"text"`, wherever they sit in the response.